Workload Identity Federation for GitHub Actions, which lets workflows call the Claude API with short-lived tokens, has prerequisites on both sides. On GitHub, you need a repository where you can edit workflow files and grant the `id-token: write` permission. In the Claude Console, you need permission to create service accounts, federation issuers and federation rules for your Anthropic organization. You also need your Anthropic organization ID, shown on the Console's Organization page at `platform.claude.com/settings/organization`.